**What does the Datadog connector for Claude actually do?**

The Datadog connector, listed on Claude's marketplace at claude.com, is described as a way to "Debug and resolve issues using Datadog telemetry." Telemetry here means the operational data that Datadog holds, such as logs, metrics and traces. With the connector added to Claude, you can analyze that telemetry, investigate it and act on it without leaving Claude, and you do so in natural language. In practice you describe what you want to know or do in ordinary words, and the connector gives Claude tools for working with your Datadog data.